The admin of a newsroom's research agents keeps a sticky note of which agents she froze this week. With a database rollback coming, she doubts that the note is complete.

Self-hosted Claude Managed Agents can give her the real list, which she needs because a restore undoes pauses made after the backup. Before restoring, she calls this on her server as an administrator and reads every page of results:

```
GET /v1/agents?include_archived=true
```

She notes each agent whose `status.type` is `pausing` or `paused`. Those are the agents to pause again after the restore. On Kubernetes, she reads the list a second time just before stopping the servers.

If no server is running to answer the call, she first starts only the new release's servers, without sandboxes, and reads the list from them. Should they fail to start, she reads it after the restore instead.